Hannah runs operations for a small bakery chain and scheduled recurring work from Cowork to reconcile supplier orders through a claude.ai connector. One morning Claude reports that the job was cancelled because it needed to ask her something. The job was an MCP task, a long Model Context Protocol tool call that runs on the connector's server and can pose questions midway.

When Claude reports in a cloud session or claude.ai chat that a task was cancelled because it asked a question, no answer is possible in that session or chat. The places where you can't answer include the **Cowork** option, Claude Code's cloud scheduled tasks, and recurring work scheduled from a chat or from Cowork. The remedy is to start the task again from an interactive Claude Code terminal session. Hannah runs `claude` in a terminal and launches the reconciliation from there.